Step 1 of `/author-commerce-evals`, the eval-building command in the commerce-builder Claude Code plugin, fixes the case schema. Claude shows the case shape defined by the commerce-evals skill, illustrated with one example from the user's own catalog. It then agrees with the user which `expected` fields the suite will use, each scored as the skill's scorer list says. A merchant suite uses the staged-change fields, and a shopping suite uses the cart fields. The vocabulary is kept to what the agent exposes.